**If we switch Claude Desktop to brokered Entra sign-in, won't users be typing their work password into the Claude app? I assumed it embeds a login page.**

No, the app never handles the password. The OS identity broker is the operating system's built-in Microsoft sign-in component: Web Account Manager on Windows, and Intune Company Portal with the Microsoft Enterprise SSO plug-in on macOS. When Claude Desktop signs in through it, the account picker that appears belongs to the operating system. The user chooses a work account there, or signs in to one, and the broker then issues the token. No page opens in a web browser during a brokered sign-in.